# How to Label a Revenue Bar Chart

These steps follow the data-visualization skill in Anthropic's Data Analyst plugin and assume a matplotlib axis named `ax`.

**1. Start the bars at zero.** The skill allows no exception for bar charts, because a bar running from 95 to 100 exaggerates a 5% difference. Line charts are treated differently and may use a non-zero baseline when the range of variation is meaningful.

**2. Define the formatting helper.**

```python
def format_number(val, format_type='number'):
    """Format numbers for chart labels."""
    if format_type == 'currency':
        if abs(val) >= 1e9:
            return f'${val/1e9:.1f}B'
        elif abs(val) >= 1e6:
            return f'${val/1e6:.1f}M'
        elif abs(val) >= 1e3:
            return f'${val/1e3:.1f}K'
        else:
            return f'${val:,.0f}'
    elif format_type == 'percent':
        return f'{val:.1f}%'
    elif format_type == 'number':
        if abs(val) >= 1e9:
            return f'{val/1e9:.1f}B'
        elif abs(val) >= 1e6:
            return f'{val/1e6:.1f}M'
        elif abs(val) >= 1e3:
            return f'{val/1e3:.1f}K'
        else:
            return f'{val:,.0f}'
    return str(val)
```

As currency, 2400000 becomes `$2.4M` and 950 becomes `$950`. An unrecognized type falls through to `str(val)`.

**3. Attach it to the axis.**

```python
import matplotlib.ticker as mticker

ax.yaxis.set_major_formatter(mticker.FuncFormatter(lambda x, p: format_number(x, 'currency')))
```

**4. Keep the text readable.** Long axis labels should be shortened or wrapped, and a 90-degree rotation is to be avoided where possible. Put data labels on key points and not on every bar, and use text annotations to call out specific points.

**5. Write the title and subtitle.** The title states the insight, and the skill's own example ranks "Revenue grew 23% YoY" above "Revenue by Month". Context such as the date range, the filters applied and the data source goes in the subtitle.